Pulling in context and taking action directly are the two reasons Anthropic gave for linking Claude to other software. In "What's new in Claude: Turning Claude into your thinking partner," dated November 20, 2025, the company offered examples of the tools that Claude can be connected to for this: Notion, Canva, Slack, Linear and Figma, among others.